Two conditions once had to hold before Claude Code would refresh the marketplace (plugin catalog) named in an install command. The plugin lookup had to have already missed, and auto-update had to be on for that marketplace. If either condition was missing, the install went ahead without that refresh. This was the behavior of Claude Code releases earlier than v2.1.232.